`GET /v1/organizations/rbac_roles` is the Admin API endpoint that lists a Claude Enterprise organization's custom roles, and it requires the `read:members` scope. The response has a `data` array of `rbac_role` objects, each with `id`, `display_name`, `created_at` and `updated_at`, plus the pagination fields `has_more` and `next_page`. In the Python SDK the call is:

```python
client = anthropic.Anthropic()

roles = client.beta.organization.rbac_roles.list(limit=20)

for role in roles:
    print(f"{role.id}: {role.display_name}")
```